**The Pre-Deploy section of `/deploy-checklist`**

Pre-Deploy is the first of four sections in the template that the `/deploy-checklist` skill produces. The skill belongs to the Engineering plugin in Anthropic's knowledge-work-plugins repository. This section holds seven checkbox items to clear before a deploy begins, two of which are marked "if applicable":

```markdown
### Pre-Deploy
- [ ] All tests passing in CI
- [ ] Code reviewed and approved
- [ ] No known critical bugs in release
- [ ] Database migrations tested (if applicable)
- [ ] Feature flags configured (if applicable)
- [ ] Rollback plan documented
- [ ] On-call team notified
```